**Comparison: planning a calendar or designing an experiment**

Bluesky Posts Skills by Automations.app, a Claude marketplace plugin, contains two skills that look beyond a single post. One arranges existing content into a plan, and the other sets up a test.

| | `bluesky-content-repurpose-calendar` | `bluesky-editorial-experiment` |
|---|---|---|
| Purpose | Plans a balanced Bluesky editorial calendar | Designs a Bluesky content experiment |
| Stated basis | Existing approved assets | A defensible comparison, decision rules and integrity checks |
| Stated limit | No scheduling or publishing | Small in scale and human-reviewed |

The calendar skill starts from material that already exists and has already been approved. Its output is a plan: the skill neither schedules the entries nor publishes them. The experiment skill produces a design, in which the comparison is meant to be defensible and comes with rules for reaching a decision and checks on integrity. A human reviews the experiment.

Both skills sit inside the limits that apply to the whole plugin. Its fifteen workflows, which span drafting, accessibility, threads, editorial planning, public evidence and review, are instruction-only. There is no live integration with Bluesky and no posting, so neither a calendar nor an experiment designed with the plugin goes live through it.